**Pleading with the model to take its time**

The system prompt of a cryptography review assistant has grown a paragraph of capital letters urging careful thought. Its author, at an organization verified to use Claude Mythos 5, added it out of fear that the model would answer hard protocol questions without reasoning first.

Claude Mythos 5 uses adaptive thinking, and on this model it is always on. Adaptive thinking means that the model itself decides how much to think about a given request. There is nothing to enable.

The control that developers have is the effort parameter, which steers that decision. On the Claude API, effort defaults to `high` for `claude-mythos-5`, so a request that leaves the parameter out already runs at `high`. When the author wants to change how much Claude Mythos 5 thinks, effort is the setting to adjust.